The monitoring dashboard for a recipe importer counts only failed HTTP calls, so it stays green while an occasional recipe never lands in the database. The importer uses structured outputs on the Claude API to get JSON that follows a schema.

A schema mismatch on models later than Claude 5.5 can show up as the stop reason `schema_enforcement_failed`, and this normally isn't an error. The status code is 200, the body has `stop_reason: "schema_enforcement_failed"`, and `stop_details` is `null`. The SDKs show that empty value as `None` in Python, `nil` in Ruby and `Optional.empty()` in Java. For streamed responses, the stop reason arrives in the `message_delta` event.

The dashboard therefore needs to count stop reasons as well as status codes. Some platforms and features differ: on Amazon Bedrock, for instance, the request returns a 400 error or the stream ends with an error.